**Q: Raw video from the Zoom Video SDK for Linux is RGB at a fixed 640x360, isn't it? I want to preview a capture.**

Neither part is right. The Zoom plugin's Video SDK Linux guide gives the captured raw video format as YUV420P, and 640x360 is only the size in its example command, which it says to adjust as needed. To preview a capture:

```bash
ffplay -f rawvideo -pixel_format yuv420p -video_size 640x360 output/video/video.yuv
```

The command declares the input as `rawvideo` with the `yuv420p` pixel format. If your capture has a different resolution, change the `-video_size` value to match it.